**Sending a CT or MRI slice to Claude**

Reading a CT or MRI scan is a task that Claude Sonnet 5.6 and the other Claude models were not designed for, since these are complex diagnostic scans. General medical images are within what Claude can analyze, yet its comments on them never replace a professional's advice or diagnosis. A developer building a health-related product on the Claude API meets these terms as the healthcare applications limitation of Claude vision.